Weeks after testing a crossword-building agent, its developer finds that the transcripts of those trial runs still exist. The developer had pictured each run vanishing once the puzzle was finished and had labeled the setup "ZDR" in the project notes.

Persistence is how Claude Managed Agents (beta, header `managed-agents-2026-04-01`) works. A session, which is where uploaded files such as the word list are mounted, is a stateful resource, and its transcript persists until you delete it. The feature is not eligible for ZDR (zero data retention). One exception exists: self-hosted Managed Agents under Legacy ZDR.

Unless the crossword project is self-hosted under Legacy ZDR, the label in the notes is wrong. Clearing out the old trial transcripts is a step that the developer has to take by deleting them.